**Briefing: how `anthropic_beta_deployments` reports why a deployment is paused**

*Subject.* `anthropic_beta_deployments` is a data source in the Anthropic Terraform provider (public beta). It lists Claude Managed Agents deployments under the read-only attribute `items`.

*Where the reason is stored.* Each item has a `paused_reason`, which says why the deployment is `paused`. It is non-null exactly when the deployment's `status` is `paused`, and null otherwise. The block `items.paused_reason` has two read-only nested attributes, `error` and `manual`.

*The doubled path.* The `error` attribute does not hold the error types directly. It contains another attribute named `error`, described as "The failed run's error." The specific error type is therefore two levels down, at `items.paused_reason.error.error`.

*The error types.* Fourteen read-only attributes are listed at that path:

1. `agent_archived_error`
2. `environment_archived_error`
3. `environment_not_found_error`
4. `file_not_found_error`
5. `mcp_egress_blocked_error`
6. `memory_store_archived_error`
7. `organization_disabled_error`
8. `self_hosted_resources_unsupported_error`
9. `session_resource_not_found_error`
10. `skill_not_found_error`
11. `unknown_error`
12. `vault_archived_error`
13. `vault_not_found_error`
14. `workspace_archived_error`

*What is inside them.* The provider's schema documentation gives each error type its own nested schema heading, but those nested schemas list no attributes. The entries for `agent_archived_error`, `mcp_egress_blocked_error` and `unknown_error`, for example, show no fields beneath them.

*Caution.* The provider is beta pre-release software, and Anthropic says that there may be breaking changes that require updates to a configuration.